A contract-summarizing product built on Claude has one plan tier in which customers get a no-retention option, and other tiers without it. An engineer wants to connect a small Google Cloud project to Anthropic today and sort out which requests go where next month.

That order is backward for a company that offers its end customers zero data retention (ZDR). Before linking any cloud account in Anthropic's Verification Portal, whether an AWS account, a Google Cloud project or an Azure subscription, the company should plan how to separate eligible traffic. It should also contact its Anthropic account team before it links. The rule covers the first link, even for a small project, and a linked cloud account can't be unlinked on your own. If the goal is ZDR for end customers on Amazon Bedrock, the link starts from AWS under its own setup procedure.